Upgrading Claude API code to another Claude model takes two documentation lookups. The guidance is organized by destination, with one guide per target model, so the developer first needs to learn which guides exist and then fetches the one that matches the new model. The list for that first lookup is on the Claude Platform Migration Guide page: `https://platform.claude.com/docs/en/about-claude/models/migration-guide.md`.